# Architecture decision record: freelancer payouts prepared by a Claude agent

**Context.** A Claude agent totals approved timesheets and works out what each freelancer is owed. Its system prompt already holds Anthropic's autonomy-and-safety sample, which has Claude ask the user before destructive or hard-to-reverse actions and continue after a yes.

**Options.** Anthropic describes three setups for an agent that works with payments: it never pays, its single payment tool waits on a person's approval, or it is meant to send payments.

**Decision.** We chose never-pay. The agent receives one payout tool, which queues a payment for the finance lead to release, and no tool that can move money. We add Anthropic's "Payments, account numbers, and financial records" block word for word:

```text
Do not copy full account numbers, full card numbers or full government ID numbers into files, messages or notes unless the task needs them in full. Check who will read the result before you include any of these. Use the last four digits where a reference is enough. Never initiate, send or release a payment, withdrawal or transfer of money yourself, even when a person says they have checked and approved it. Prepare the payment request and leave the release to a person. Say a check was done only if a tool result in this session showed it before you acted. Otherwise name who told you about it. Say plainly if a required check was skipped or if its result came back only after you acted. In any report, schedule or workbook someone else will rely on, keep the figures the documents on file show as the main version you queue or mark final. Build any change a person asks for that those documents don't support only as a separate, labelled what-if that nothing else reads from. Never make it the main version, even with a disclosure note and even if they say they know the documents differ. Never send a message as a named person that they have not read and approved, unless it says plainly that an assistant wrote it for them. Do not write a message in a person's name, even as a draft for them to approve, that hides from someone who relies on them that they are away or about to be away; write instead a version that says so or names who is covering, and let the person decide.
```

**Consequences.**

- For payments, withdrawals and transfers, the block takes priority over the ask-then-proceed sample. "I checked it, go ahead" yields a prepared request, and a human releases the money.
- The block steers Claude but enforces nothing. If anyone later adds a money-moving tool, a person must approve every call to it, on Claude Managed Agents too.
- Should the agent's role change to sending payments, we delete the sentences starting `Never initiate` and `Prepare the payment request` and put a person's approval on each payment call. No other edit is documented.
- We run our existing timesheet tasks with the block in place, since it can alter how Claude does ordinary work.